For looking up experts from within Claude, one marketplace plugin offers a pair of tools called Search Experts and Expert Profile. Events are served by a tool named RSVP to Event, and the plugin also carries My Projects and My Account. The plugin that lists these five tools is GLG, which its listing describes as giving access to an expert network directly in Claude.